Consider a writing tool whose maker would prefer that each client company carry the cost of the Claude usage inside the tool. The clients can pay through Claude organizations of their own, but none of them can link until the maker has done some groundwork: someone holding the Admin role in the maker's Claude organization sets the tool up as an OAuth app in the Claude Console, one time only. Every setup step requires that role. Claude Platform calls this arrangement Linked billing, and offers it in beta on the Claude API.